Zero history mismatches and an essentially unchanged score are what a migrated integration aims for on Claude API models with preserved thinking, where editing earlier turns invalidates later `thinking` blocks. The score need not equal the old one exactly; it should fall within noise of the eval's existing result for the original harness, called Arm 1. The mismatch side means the test slice, run with `drop_block` set, shows no `prefix_binding_mismatch` entries. Together these two conditions form the target for Arm 3 of the three-arm protocol.